An old cloud session, or an old session on another of your computers, may be impossible for Claude to address by name even though cross-session messaging is on and `/list-agents` works. The cause is the reading order and its cutoff: Claude Code starts from the most recent sessions in those lists and quits after a bounded number of pages, so older entries can drop beyond its reach.